A developer generating long market reports in Go sees a reply end before it is finished. Her workaround is to send "please continue" as a new user message, which clutters the conversation.

On a message thread (beta) in the Anthropic Go SDK, a conversation kept on the server, she can resume the turn instead. This needs the `resumption-2026-10-08` beta and `Resumption` enabled. With both in place, a `Send` with no messages resumes a turn that stopped early:

```go
resumed, err := thread.Send(ctx, anthropic.BetaMessageThreadSendParams{})
```

If the work was being driven by a tool runner from `thread.NewToolRunner`, the object that runs the tool loop, and that runner stopped at such a turn, she creates a new runner to continue.